**Troubleshooting: an unknown CA is listed on a Claude Enterprise MCP tunnel**

**Symptom.** A `tunnel_certificate_added` alert came from the Compliance API, or **Certificates** on the tunnel's page shows a certificate authority (CA) fingerprint you don't recognize. Anthropic verifies your proxy's server certificate against the tunnel's CAs, so each one should have a known origin.

**Check whether your list is complete.** An overlooked install can make a legitimate CA look foreign. Print the fingerprint for all installs of the tunnel, counting stopped ones and those that share a cluster or host. On Helm, target each by its own name and cluster context. On Docker Compose, use each one's own deployment directory. A host that was added to an install has the same CA as the first host.

**Review nearby activities.** If the Compliance API is on, `tunnel_token_minted` and `tunnel_token_revoked` record the creation and revocation of connect tokens and setup tokens. `tunnel_certificate_revoked` records a CA being revoked, and `tunnel_archived` records a tunnel being archived.

**If nobody can account for the CA:**

1. Bring in an Owner and follow the steps for revoking an unused certificate. Those steps first exclude the case of an old CA that an install is still serving.
2. If that check leaves the CA unexplained, treat the tunnel as compromised and follow the response for a compromised MCP tunnel. This applies even when the Owner has already revoked the CA.

**A fix that doesn't work.** Revoking the token that added the CA does not remove the CA. Anthropic keeps trusting it until an Owner revokes the CA directly.